A Python developer at a craft brewery is wrapping the calls that inspect the helper agents of a supply planner. The URL names the session before the helper, so his first draft passes two positional IDs in that order to every method.

The Claude Managed Agents (beta) SDK arranges them differently. Each agent in a multiagent session runs in a thread, and the thread methods live under `client.beta.sessions.threads`. Only `.list` takes the session ID alone. The four methods that target one thread take the thread ID first and the session as a keyword:

```python
threads = client.beta.sessions.threads
threads.list(session_id)
threads.retrieve(thread_id, session_id=session_id)
threads.archive(thread_id, session_id=session_id)
threads.events.list(thread_id, session_id=session_id)
threads.events.stream(thread_id, session_id=session_id)
```

So `.retrieve(thread_id, session_id=...)` corresponds to `GET /v1/sessions/{sid}/threads/{tid}`, even though the path puts the session first.